When a business runs on software that isn't among the existing integrations, its data can often still reach the owner's workflows. The owner names the system and describes the need, and Claude can usually create the link itself. Two limits apply: access begins as read-only, and nothing is changed until the owner approves. Anthropic describes this option as part of Claude for small business.